# Design note: session retention and self-hosted runners in Claude Tag

**Context.** Our Claude Tag sessions, the work Claude does in Slack, run in a self-hosted environment on our own runners. We plan to turn on **Retention period for Claude Tag sessions**, an Enterprise-plan setting under **Organization settings > Data and privacy**, in the **Data retention** section. It stands apart from the other retention periods there and can delete only Claude Tag sessions and sessions they start.

**Gap 1: files on runners.** When the setting deletes a self-hosted session, it deletes the copy Anthropic stores. The session's local transcript, uploaded files, repository clones, and copy of Claude's memory stay on the runner. The admin and Slack actions that delete Claude-side data leave them as well.

*Decision:* start each runner with this flag, which has the runner delete most of those files when a session ends.

```
--remove-session-state
```

The flag doesn't remove the copy of memory or the repository clones that the runner reuses, so deleting those remains our job.

**Gap 2: later sessions reading leftovers.** Files that remain could be read by a later session.

*Decision:* run every session in its own fresh container.

**Gap 3: unpushed work.** A runner may still hold a session at the moment the setting deletes it. The runner then stops the session and, as it does at the end of any session, normally removes any local branch or working tree created for that session alone. Work that was never pushed can be lost.

*Decision:* add a `post-session` hook that saves unpushed work.